**Q: I built a brand guidelines skill, uploaded it, and Claude keeps ignoring it when I ask for slides. Any ideas?**

Work through four checks. First, verify that the skill is toggled on in Customize > Skills, since disabled skills aren't available to Claude. Second, look at the skill's description field and make sure it clearly explains when the skill should be used. Third, make sure the skill's instructions are clear and well-structured.

Finally, try being more explicit in your request and name the skill, for example: "Use my brand guidelines skill to create a presentation."